Eligible organizations can get Zero Data Retention (ZDR) while using Claude's most capable models. In this arrangement, a bucket in the organization's own cloud account receives encrypted copies of prompts and responses, and Anthropic retains neither prompts nor responses. The encrypted copies are known as Sealed Safety Data. The beta offering, available on Claude Models on Google Cloud (Anthropic managed), Claude Platform on AWS, and Claude Platform, is Enterprise Frontier Safeguards, or EFS.